Token-threshold compaction lets the Claude API manage context inside ordinary requests. The developer adds one parameter that sets a trigger, and once input tokens reach it, the API has Claude summarize the older turns into a block. The application appends the response as usual, and the API drops whatever came before the block. Since the work happens within the request that reaches the threshold, background operation is not possible. The feature, compaction at a token threshold, is in beta.